Cost estimates and context window checks built on token counts from a model older than Claude Opus 4.7 don't carry over to Claude Fable or Claude Mythos 5, 5.1, and 5.2. Those newer models have a different tokenizer that yields roughly 30 percent more tokens, depending on content. The remedy is to recount each prompt under the destination model's ID, for example `"claude-fable-5-2"`, using Claude's token counting endpoint, `messages/count_tokens`.